Arctic Frost, a theme in the theme-factory skill of Anthropic's anthropics/skills GitHub repository, specifies its typography in two parts. Headers are set in DejaVu Sans Bold, and body text is set in DejaVu Sans. The fonts accompany a four-color palette in a theme described as cool, crisp and winter-inspired.